Code that streams every Compliance API download to disk as binary needs a separate branch for Claude Enterprise artifacts, which arrive as JSON. The text of the requested revision is in `content`, next to the descriptive fields `title` and `artifact_type`. Each new revision has an identifier of its own, so the artifact's unchanging `id` is the wrong thing to send. Download artifact content takes the `version_id` listed in an assistant message's `artifacts` array.